**Q: What can a deployment's opening user message contain? Anthropic Terraform provider.**

It can contain documents, images and text. In the `anthropic_beta_deployment` resource, `initial_events.user_message` has a `content` list, which is an array of content blocks for the user message. The blocks have three optional attributes: `document`, `image` and `text`. A `text` block holds its content in an inner `text` string, while `document` and `image` blocks each take a `source` that says where the data comes from.

```terraform
user_message = {
  content = [
    {
      text = { text = "Compile yesterday's orders into report.md." }
    },
  ]
}
```

The message is one of the `initial_events`, which are sent to each session immediately after the session is created from the deployment.